`hostContext.safeAreaInsets` is a value available to MCP app widgets running in the Claude host. Its shape is `{top, right, bottom, left}`, and the numbers are in pixels. Anthropic's `build-mcp-app` skill, which covers adding in-chat widgets to MCP servers, tells developers to honor these insets in order to account for device notches and for the composer overlay.